`agent.thinking` previews on a Claude Managed Agents stream consist of a single event. With that type listed in the `event_deltas[]` live-preview parameter, the connection receives an `event_start` meaning "thinking has started", and no `event_delta` events follow it. The preview concludes with the buffered `agent.thinking` event, which holds no thinking content either. A client can use these events to indicate progress, but there is no text to read out of them.